Money is tight for Kwame, a graduate student in history, and he is unsure about leaving the AI assistant that has helped with his thesis notes. He would like to test Claude first without paying, and decide later whether to bring over what his current assistant knows about him.

Anthropic's memory import page describes that order of events. It says users can try Claude on the free plan, import their memory when they're ready, and see for themselves. The import therefore doesn't have to be the first thing Kwame does.

When he decides to go ahead, memory import brings his preferences and context from another AI provider into Claude. He pastes the prompt that Anthropic provides into a chat with that provider, then copies the results into Claude's memory settings, and Claude updates its memory.